`anthropic.BetaManagedAgentsAgentMessageEvent` and `anthropic.BetaManagedAgentsAgentToolUseEvent` are two event types that a Claude Managed Agents session stream yields in the Go SDK (beta). The message event holds the agent's text: range over `event.Content` and read `block.Text` from each block. The tool use event reports which tool is in use through `event.Name`.

```go
switch event := stream.Current().AsAny().(type) {
case anthropic.BetaManagedAgentsAgentMessageEvent:
    for _, block := range event.Content {
        fmt.Print(block.Text)
    }
case anthropic.BetaManagedAgentsAgentToolUseEvent:
    fmt.Printf("\n[Using tool: %s]\n", event.Name)
}
```